**Q: Am I right that the `.txt` files in the Anthropic SDK's shared accumulator fixtures contain the whole HTTP response, headers included, and not just the event data?**

Yes. In the shared accumulator fixtures found in anthropics/anthropic-sdk-php, each `<case>.txt` file is the captured raw HTTP streaming response, kept verbatim. It opens with a status line, continues with the response headers and a blank line, and ends with the `text/event-stream` body. That body is made of `event:`/`data:` frames, and it includes the `ping` and `message_stop` frames. The fixtures README describes the content as what this command, shown there with an abbreviated URL, writes to a file:

```sh
curl -N -D - .../v1/messages
```